While inspecting outgoing traffic from a podcast show-notes tool, a developer notices that requests to Claude carry nothing identifying the trace they belong to. He had assumed that creating and registering a tracer provider took care of everything.

It does not. In OpenTelemetry, a propagator is the component that writes trace information into request headers. The Anthropic TypeScript SDK relies on the globally registered propagator to send the `traceparent` and `baggage` headers, and the `TracerProvider` class from `@opentelemetry/sdk-trace` registers no propagator at all. The application has to register one itself with `propagation.setGlobalPropagator(...)`.

```typescript
import { propagation } from "@opentelemetry/api";
import {
  CompositePropagator,
  W3CBaggagePropagator,
  W3CTraceContextPropagator,
} from "@opentelemetry/core";

propagation.setGlobalPropagator(
  new CompositePropagator({
    propagators: [new W3CTraceContextPropagator(), new W3CBaggagePropagator()],
  }),
);
```

This call belongs in the tool's startup code, next to `trace.setGlobalTracerProvider(provider)`.